A local newspaper keeps each decade of back issues as one compressed file holding roughly 900 articles. The developer of its research assistant wrote a loop that unpacks the bundle and uploads the articles one by one, and it runs past the 500 files that a Claude Managed Agents (beta) session supports.

The loop is not needed. Archives such as `.zip` and `.tar.gz` can be mounted still compressed, because the agent can extract them using bash. One upload through the Files API and one resource entry cover the decade, as in this Python session:

```python
session = client.beta.sessions.create(
    agent=agent.id,
    environment_id=environment.id,
    resources=[
        {"type": "file", "file_id": file.id, "mount_path": "/1980s.zip"},
    ],
)
```

Here `file` is the uploaded archive, and `agent` and `environment` already exist. The developer tells the agent to extract `/mnt/session/uploads/1980s.zip` before it searches the articles.